**Q: After bumping the Anthropic Go SDK, my beta Messages code can't find `SkillID` on `BetaSkill`. Where did that struct go?**

It was renamed. In version 1.68.0 of anthropic-sdk-go (2026-08-27), the beta Messages type that represents a container skill reference, the one with `SkillID`, `Type` and `Version` fields, changed from `BetaSkill` to `BetaContainerSkill`. Its companion type was renamed at the same time:

```
BetaSkill       -> BetaContainerSkill
BetaSkillType   -> BetaContainerSkillType
BetaSkillParams    (unchanged)
```

The request-side `BetaSkillParams` kept its name, so references to it can stay. The name `BetaSkill` still exists after 1.68.0, but it was reassigned to the Skill object that `client.Beta.Skills.New()`, `Get()` and `List()` return, which is a different type from the container reference.